**Troubleshooting entry: names and network paths in a Docker Compose MCP tunnel (Claude Enterprise)**

On Docker Compose, the file `config/tunnel-client.yaml` configures the MCP tunnel client, and two of its settings account for distinct symptoms. The remaining symptoms here point to the network around the stack. For a research preview tunnel in claude.ai, use this entry only on release 3.0.0 or later.

**Symptom: the connector can't be added, or it lists no tools.**
Compare the subdomain of the connector URL with your routes. Each install needs a matching route, and Compose also needs the name under `servers` in `config/tunnel-client.yaml`. Requests for a name that isn't known don't reach the proxy. Correct the URL or add the missing route.

**Symptom: the client never connects, and `doctor` fails at `local proxy`.**
`doctor` is the tunnel client's diagnostic command, run from the deployment directory:

```bash
docker compose exec tunnel-client /tunnel-client doctor --config /etc/tunnel-client/config.yaml
```

For this failure, take the error from the proxy's logs. Then open `config/tunnel-client.yaml` and verify that `proxy.url` equals `http://mcp-proxy:8080`.

**Symptom: `doctor` fails at DNS or TCP.**
Set your firewall rules beside the stack's outbound connections and look for the difference.

**Symptom: `doctor` fails at TLS.**
Ask whether a forward proxy intercepts TLS on this network. If one does, the fix for `certificate signed by unknown authority` applies. If none does, the firewall is the thing to check.

**Symptom: the `tunnel-client` container isn't running.**
Get the error from `docker compose logs tunnel-client` and work from that message.